Kwame is a cloud engineer whose company reaches Claude through Claude Platform on AWS. He was handed a snippet for removing a departed customer's user profile, but it targets api.anthropic.com with a bearer API key, while his shell holds AWS credentials.

The same beta Delete User Profile operation has a form for Claude Platform on AWS. It goes to the regional `aws-external-anthropic` host, is signed with AWS SigV4 request signing, and carries a session token plus a workspace ID:

```bash
curl https://aws-external-anthropic.$AWS_REGION.api.aws/v1/user_profiles/$USER_PROFILE_ID \
    -X DELETE \
    -H 'anthropic-version: 2026-10-21' \
    --aws-sigv4 "aws:amz:$AWS_REGION:aws-external-anthropic" \
    --user "$AWS_ACCESS_KEY_ID:$AWS_SECRET_ACCESS_KEY" \
    -H "x-amz-security-token: $AWS_SESSION_TOKEN" \
    -H "anthropic-workspace-id: $ANTHROPIC_AWS_WORKSPACE_ID"
```

`USER_PROFILE_ID` is the profile's `uprof_...` ID, and `AWS_REGION` appears in both the hostname and the signing string. Kwame's application should stop sending that profile ID before he runs the command.